Signups for a language school's newsletter jumped one week and sagged the next, and the owner cannot tell whether something real is happening.

For trend identification, the performance-report skill in Anthropic's marketing plugin lists five things to look for in performance data:

1. **Directional trends**: whether the metric goes consistently up, down or flat over 4+ periods.
2. **Inflection points**: where performance changed direction, and what happened then.
3. **Seasonality**: predictable patterns by day of week, month or quarter.
4. **Anomalies**: one-time spikes or drops, what caused them and whether they are repeatable.
5. **Leading indicators**: metrics that change first and predict future outcomes.

Two weeks fall short of the four or more periods that a directional trend needs. If the jump proves to be a one-time spike, it is an anomaly, and the owner's questions become its cause and its repeatability.